**`/chrome` Status values other than Enabled**

The `Status` line of Claude Code's `/chrome` command helps when Claude's `mcp__claude-in-chrome__*` browser tools are missing from a CLI session. Three of its values call for these actions:

- **Not connected**: choose "Reconnect extension" in the `/chrome` menu.
- **Not enabled in this session**: choose "Reconnect extension", then follow the message shown under the menu.
- **Turned off in /mcp**: run `/mcp`, select `claude-in-chrome`, and select **Enable**.

If `/chrome` itself isn't available, check the Chrome integration prerequisites.